**`ip_allowlist_cannot_remove_last_range` and `ip_allowlist_would_lock_out`**

These two HTTP 400 codes come from the Claude API's beta Replace IP Allowlist endpoint, `POST /v1/organizations/ip_allowlist`, and apply while the organization's IP allowlist is enforced. `ip_allowlist_cannot_remove_last_range` means the new list would be empty; add a range, or turn enforcement off first. `ip_allowlist_would_lock_out` means the new list omits the address the request came from. That address is the only one checked, so a replace that passes can still shut out the organization's other systems.